Before any code gets written, the developer of a garden-planning app wants to break "add an autonomous planting-schedule helper" into tickets in a sensible order.

Claude Managed Agents (beta) is built around four concepts that make natural ticket boundaries. An **agent** is the model, system prompt, tools, MCP servers and skills. An **environment** is the configuration for where sessions run. A **session** is a running agent instance performing a specific task within an environment. **Events** are the messages exchanged between the application and the agent.

The workflow gives the order:

1. Create an agent.
2. Create an environment, either a cloud sandbox or a self-hosted one.
3. Start a session that references both.
4. Send events and stream the responses.
5. Steer or interrupt the agent as needed.

The session ticket depends on the first two, and the app's progress display depends on the fourth.